# Repairing test assertions on Managed Agents event types

A test suite for a Claude Managed Agents integration often checks that an event is an agent message. SDK releases for API version 2026-10-21 turn required one-value fields into constants and delete their enums, so such checks need new right-hand sides. The JSON is unchanged, and only the language-level comparison differs.

**Java SDK v3.** The `type()` accessor is removed for these fields. Compare the `com.anthropic.core.JsonValue` from `_type()`:

```java
// Old
message.type().equals(BetaManagedAgentsAgentMessageEvent.Type.AGENT_MESSAGE)
// New
message._type().equals(JsonValue.from("agent.message"))
```

Tests that identify a union variant with `is*()`, `as*()` or the visitor can stay as written.

**Ruby SDK v2.** The constant `Anthropic::Beta::Sessions::BetaManagedAgentsAgentMessageEvent::Type::AGENT_MESSAGE` was deleted, and a symbol takes its place:

```ruby
event.type == :"agent.message"
```

These fields are declared as a constant, matching `Anthropic::TextBlockParam`.

**PHP SDK.** The property is a plain string that defaults to its one value, as `Anthropic\Messages\TextBlockParam` already did it. Nearly every affected class is a Managed Agents class under `Anthropic\Beta`.

```php
$event->type === 'agent.message';
```

Fixtures need attention too. A case like `Anthropic\Beta\Sessions\Events\ManagedAgentsTextBlock\Type::TEXT` is gone, and `withType()` must be given the string.

**Assertions to leave alone.** Only required fields changed. Where `type` is optional the enum is still there, for instance on `Anthropic::Beta::BetaManagedAgentsGlobToolConfigParams` in Ruby and on `Anthropic\Beta\Environments\BetaPackages` in PHP. Tests that compare against those enums keep working.